A recruiter named Ilse sells a training course to operations managers at logistics companies. She needs her ads shown to people with that role and level, in that industry, and she would like some posts to run as ads without cluttering her company's page.

The `linkedin-ads` component of Social Ads by OG, a Claude marketplace plugin that works on live ad accounts, covers this kind of LinkedIn work. Its listing names campaign groups, campaigns (which it equates with ad sets), Company Page posts and dark posts, sponsored content and text ads. Targeting can be by job title, function, seniority, industry and company, which matches Ilse's need to reach managers in logistics. On LinkedIn, new campaigns made through the plugin start as drafts, and account changes show a preview first.